**Outline: Move to `v1beta1`**

"Move to `v1beta1`" is the procedure that takes self-hosted Claude Managed Agents sandboxes on GKE off the Agent Sandbox `v1alpha1` API. Its steps run in a fixed order:

1. Get GKE to serve both APIs.
2. Edit each sandbox values file.
3. Switch each environment.
4. Store every object as `v1beta1`.
5. Record `v1beta1` as the only stored version.
6. Update owner references.

A check of the migration follows. On GKE 1.37.2-gke.1325000 or later, begin with cluster recovery instead.